Engineers on a contract-summarizing tool record the headers of each outgoing Claude call from a Java interceptor, code that handles a request before it is sent. On v2 of the Claude Java SDK, the default API version never showed up in those records, so they typed the version into their log message by hand.

The gap came from ordering. In v2, the backend attached the default `anthropic-version` header only after the interceptors had finished. In the Java SDK release for Claude API version `2026-10-21`, the client attaches it before interceptors run. The header is therefore already on the request the interceptor receives, and the hand-typed value can give way to the real one.

One consequence matters for interceptors that set their own version: they should call `replaceHeaders`, since `putHeader` now adds a second value.